A developer of a course-enrollment helper left script execution off and considers scripts impossible. Reviewing logs, she finds a navigation to an address starting with `javascript:` that her approval hook passed without a prompt.

In the beta browser toolset of Anthropic's Python and TypeScript SDKs, a `javascript:` URL in a `navigate` call runs script in the current page, even when the `javascript_exec` member is off. The `confirm` callable, which approves or refuses calls, sees it only as a `navigate`. A callable that asks only about `javascript_exec` and `file_upload` would approve it.

Her driver, the class that operates the browser, must refuse `javascript:` URLs. The URL policy, passed as `url_policy` (TypeScript: `urlPolicy`), checks the URL of each `navigate` call. Anthropic's example policy refuses `javascript:` URLs before `confirm` runs, and her own policy should reject them too.